# Troubleshooting: Claude Tag reports that a Google Cloud request was refused

This entry applies to Claude Tag channels that use a Google Cloud identity connection, in which Claude trades a short-lived token at your workload identity provider and then calls a Google API. First work out which of those two steps failed.

**Symptom: the provider refused the token.**
Usually the provider's attribute condition, the rule that decides which tokens the pool accepts, didn't accept this token. Start with the organization ID written in the condition. If it is correct, move on to the issuer URL, which should be `https://identity.anthropic.com/agents`, and then the allowed audience.

The error that Claude shows doesn't include Google's reason for refusing. The Security Token Service audit log entry, which records the exchange, can show it, provided that Data Access audit logs were enabled for that API beforehand. Finding no entry proves little: Google skips logging for some refused exchanges, so a token may still have been sent.

**Symptom: a permission error on the API call.**
Two causes fit. Either the IAM role grant is absent or too narrow for the call, or a VPC Service Controls perimeter rejected it.

**If a perimeter is involved.**
A perimeter around any project that the connection uses can refuse Claude's requests. Consider each of the three request types: exchanging the token, acting as the service account (when the connection names one), and calling the Google API. Wherever the request's project sits inside a perimeter that restricts the API concerned, add an ingress rule to that perimeter.

**Symptom: still refused right after editing the perimeter.**
Perimeter changes can need up to 30 minutes to take effect. Confirm the fix by asking Claude to run the failed request again.